The inventory-planner skill in Anthropic's Small Business plugin tells Claude to check for a stockout in last year's comparison window, the calendar period used to compute a seasonal factor. If an item was out of stock last June, for example, last June's units understate demand, and a factor built from them will under-order this June. In that case Claude is told to say so instead of applying the factor.